A product marketer at a bicycle brand notices that two search phrases can look alike while the people typing them want different things, and she wants each keyword labeled by purpose before she plans pages. The keyword research step of the `/seo-audit` skill, in Anthropic's Marketing plugin from the anthropics/knowledge-work-plugins repository, includes this labeling under the name intent classification. For each keyword opportunity, the skill classifies search intent as one of four types: informational, navigational, commercial or transactional. The label sits alongside the skill's other keyword assessments, such as relative search volume (high, medium, low) and difficulty (easy, moderate, hard). She can get it by running `/seo-audit` on her domain or a topic with keyword research as the audit type, or with the default full site audit, which covers every step.